When PHP code hangs while opening the event stream of a Claude Managed Agents session, check which HTTP client carries the request. A session's stream is open-ended, and PHP's default PSR-18 client buffers, so the call never returns. The remedy is a streaming Guzzle transporter on `streamStream()` alone, while calls such as `$client->beta->sessions->events->send()` go on using the default client.

```php
$streamingClient = new GuzzleHttp\Client(['stream' => true]);

$stream = $client->beta->sessions->events->streamStream(
    $session->id,
    requestOptions: ['transporter' => $streamingClient],
);
```